Webhook subscriptions are one half of session monitoring in Claude Managed Agents (beta). Subscribe to the webhooks that signal when a session needs attention, and verify the signature on every delivery. The other half is a scheduled check, needed because you can miss a delivery: list your sessions regularly and inspect the idle ones. If you use async tools, where a tool call can wait for your answer while its session is still active, include `running` sessions in the check and look for waiting calls.